For a job with a finish time, the `/claude-api latency-optimize` workflow takes the whole job's wall-clock time at production's concurrency as the wait that usually matters. Wall-clock time is the elapsed time from the job's start to its end, and production's concurrency is how much work runs at once in production. The unit being timed is the complete job rather than a single Claude request. The workflow states this default as an assumption.